The mockup for an interior-design app includes a panel titled "Reviewer's thoughts," meant to fill with live text while a mood-board brief written by an agent is being checked.

Claude Managed Agents (beta, `managed-agents-2026-04-01`) cannot feed that panel. In an outcome, a separate grader with its own context window scores the agent's work against a rubric, and its reasoning is opaque. While it runs, the client receives `span.outcome_evaluation_ongoing` events. These are heartbeats carrying the `outcome_id`. They show that grading is under way and say nothing about what the grader is thinking.

A design that fits the available data has three steps. Show a "checking your brief" indicator at `span.outcome_evaluation_start`, keep it alive on each heartbeat for that `outcome_id`, and replace it at `span.outcome_evaluation_end`, which supplies the `result` and a text `explanation` of the verdict.